**Reading a key's details after turning it off**

When a key is disabled through the Claude API, the response describes that key. It gives identity (`id`, `name`, `partial_key_hint`), timing (`created_at`, `expires_at`), the creator (`created_by`), the kind of key and who it acts as (`key_type`, `principal`), where it belongs (`scope`) and its state (`status`). A `type` field fixed at `"api_key"` labels the record. This response shape is the `APIKey` object, returned by the Disable API Key endpoint.